A history edit, in Claude API prompt caching, includes adding a per-turn reminder to `messages` on one request and taking it out on the next. The prompt cache matches on an exact prefix, so it misses from the reminder's former position onward. Nine models carry a second cost: on Claude Fable 5.2, Claude Mythos 5.2, Claude Fable 5.1, Claude Mythos 5.1, Claude Opus 5.6, Claude Opus 5.5, Claude Sonnet 5.6, Claude Sonnet 5.5 and Claude Haiku 5.5, every thinking block that comes after the removed reminder is invalidated as well.